**Porting credential code between SDK languages**

Code that creates an environment variable credential for a self-hosted Claude Managed Agents server needs different field names in different SDKs. A Go or C# developer capitalizes every word and writes `Networking`, `AllowedHosts`, and `InjectionLocation`. A Java or PHP developer starts with a lowercase letter and uses `allowedHosts` and `injectionLocation`. All of these map to `networking`, `allowed_hosts`, and `injection_location`, the fields that set the credential's network type, its hosts, and where the egress gateway places the secret.